# Installing Claude Code plugins outside the terminal: three surfaces compared

A Claude Code plugin brings its skills, agents, hooks, and MCP servers with it, and it comes from a marketplace, a catalog of plugins. The terminal is one place to install one. The desktop app, VS Code, and cloud sessions each have their own route.

| Surface | Starting point | Scope choices |
|---|---|---|
| Desktop app, **Code** tab (local or SSH session) | **+** next to the prompt box, then **Add plugins** | Your user account, this project, or local-only |
| VS Code, Claude Code panel | `/plugins` in the prompt box | **Install for you**, **Install for this project**, **Install locally** |
| Cloud session | claude.ai/customize/plugins | The plugin is added to your claude.ai account |

**Desktop app.** The **+** menu may show **Plugins** where you expected **Add plugins**. In that case select **Plugins**, then **Browse plugins**, and if **Browse plugins** isn't there, select **Manage plugins**. Pick the plugin in the browser that opens and choose a scope.

**VS Code.** Typing `/plugins` opens **Manage plugins**. Search on the **Plugins** tab, click **Install**, and select a scope. An empty **Plugins** tab means you should first add `anthropics/claude-plugins-official` on the **Marketplaces** tab.

**Cloud session.** At claude.ai/customize/plugins you can pick a listed plugin, add a marketplace, or upload a plugin, and then you start a new session to use it. On Team and Enterprise plans, an Owner decides which of those options are open to you. Plugins installed on your computer at user or local scope aren't available in cloud sessions.